An HR business partner with staff in both California and Texas objects that he has no time for a setup interview. The `cold-start-interview` skill of the employment-legal plugin (anthropics/claude-for-legal) gives Claude a rationale to offer when a user pushes back on the time cost.

Every command in the plugin reads from the configuration that the interview writes, so a generic configuration gives generic output. The skill lists what that looks like: a default jurisdiction table, a default list of high-risk termination flags, a default escalation matrix, and a review that treats California and Texas the same way. The output becomes specific when he supplies the actual footprint of where employees are, the actual hiring and termination triggers, and the actual reporting lines. The skill describes the result as "a tool that knows where your people are and what has bitten you before."